Will a script that Claude runs in the code execution tool be able to invoke the other tools in the same request? That ability is programmatic tool calling, and acceptance of the code execution tool doesn't settle it. Claude Haiku 4.5 takes the tool, with `server_tools.code_execution.supported` at `true` in the Models API, yet its `code_execution.supported` is `false`. The answer lives in the top-level `code_execution` capability, not the one under `server_tools`.